A department head in microbiology is choosing training to recommend to her staff and wants to see the outline before she forwards anything. Claude Academy's "AI Fluency for Scientists (beta)" is aimed at working life scientists and is organized into six sections, in this order:

1. Lay the groundwork
2. Give AI the context and goals it needs
3. Build good habits for working with AI
4. Learn to work agentically
5. Find the edge of Claude's evolving capabilities
6. Set benchmarks for the progress that matters to you

She can tell her staff what the sections produce: data-sharing rules from the first, seven habits from the third, a tested skill and a weekly reporting agent from the fourth, and a personal benchmark from the sixth. The course is in beta.